# Mock Interview: Unions and Optional Fields in the Anthropic Go SDK

**Interviewer:** A Claude API parameter can take one of several shapes. How does the Go SDK express that in a request?

**Candidate:** As a struct with one field per variant, each prefixed with `Of`. I set the one I want. Only a single variant may be non-zero, and that is the one serialized. For the bash tool:

```go
tool := anthropic.ToolUnionParam{
	OfBashTool20250124: &anthropic.ToolBash20250124Param{
		Type: "bash_20250124",
		Name: "bash",
	},
}
```

**Interviewer:** Someone hands you a union built elsewhere. How do you learn which variant is filled?

**Candidate:** `param.IsOmitted(any)` checks the presence of any field tagged `omitzero`, and variant fields carry that tag. Its companion, `param.IsNull`, answers a different question. It reports true when a field was given `param.Null[T]()` or `param.NullStruct[T]()`.

**Interviewer:** Take an illustrative `AnimalUnionParam` holding `OfCat: &Cat{...}`, where the cat has an owner with an address. Change the zip code.

**Candidate:** The union struct has methods for its subproperties, and each returns a pointer to the value if present. I chain them and guard against nil before writing:

```go
if address := animal.GetOwner().GetAddress(); address != nil {
	address.ZipCode = 94304
}
```

**Interviewer:** Last one. In an example params struct, why does `ID: "id_xxx"` use a bare string while `Name` uses `anthropic.String("...")`?

**Candidate:** `ID` is required, so it takes a plain value, the same way a required `X: 0` does. `Name` is a `param.Opt[T]`, and those are set through constructors like `anthropic.String(string)` or `anthropic.Int(int64)`, as in `Y: anthropic.Int(1)`. If I leave a non-required field out, it is never serialized.